**Q: Can I let Claude Code fetch any web page without prompts but leave my sandbox's host allowlist exactly as it is?**

Yes. Allow the bare tool name, with no `domain:` part, in `settings.json`:

```json
{
  "permissions": {
    "allow": ["WebFetch"]
  }
}
```

Claude then fetches pages without asking. The bare rule adds nothing to the sandbox allowlist, the list of hosts sandboxed commands may reach, so a sandboxed `curl` against a host outside that list still makes Claude Code prompt you for the host.

Auto mode, where a classifier reviews actions instead of you, handles that case differently: Claude names the host in the command's per-command allowed domains, and the classifier reviews it.